**Keeping later EKS releases from creating the RuntimeClass**

When an EKS cluster hosts self-hosted sandboxes for more than one Claude Managed Agents environment, only the first `cma-sandboxes` Helm release should create the RuntimeClass for gVisor. The releases share a settings file, so the difference between them belongs on the command line and not in the file. A release such as `cma-second` carries an extra flag every time it is installed or upgraded, while the first release never does. That flag is `--set runtimeClass.create=false`, and the shared file leaves `runtimeClass.create` out altogether.

```sh
helm install cma-second oci://us-docker.pkg.dev/anthropic-public-registry/sandboxes/charts/cma-sandboxes --version <version> --namespace cma-second -f cma-values.yaml --set runtimeClass.create=false --wait
```